**Post-incident note: risk detection emails arrived without a console link**

*System:* a self-hosted Claude Managed Agents server on Docker Compose with risk detection, which reviews agent sessions and emails about new high-risk ones that a daily check finds.

*Symptom.* The emails arrived with no link to the console, because `console.url` was not set.

*First attempt.* An operator added a new section for the console at the bottom of the settings file, not noticing that a section with the same name was already there. The server log, read with the command below, contained `a key is written twice`.

```
docker compose logs migrate cma-server
```

The operator merged the two sections into one, which is the fix for that message, and restarted the server.

*Second attempt.* The value had been typed as `http://agents.example.com`. The log showed `console.url is not an https URL`, since the setting needs an `https` address.

*Third attempt.* The operator pasted an address from a browser tab, `https://agents.example.com:8443/agents`. This time the message was `console.url carries a path`. The setting holds only the scheme, host, and port, so the final value was `https://agents.example.com:8443`, followed by another restart.

*What slowed the fix.* The operator ran the `check-mail` command several times and saw none of these three messages. That command shows the mail-related settings errors. Errors about `console.url` or about the settings file have to be read in the server log, which shows all of the settings errors.

*Runbook changes.*

1. Search the settings file for an existing section before adding one.
2. Write `console.url` with `https` and nothing after the host and port.
3. Restart the server after fixing any settings error.